**Q: Doesn't something in the MCP tunnel stack rotate TLS certs for me? I assumed a background job handled expiry in Claude Enterprise.**

That depends on who issued the server certificate. If the tunnel uses your own certificates, meaning you issued the server certificate from your own certificate authority (CA), nothing rotates it. No job renews it, and once it expires, requests through the tunnel fail. Track the expiry date and issue a replacement yourself before that date arrives.

The situation differs when the tunnel's setup component issues the server certificate. In that case you don't follow the manual renewal procedure; your task is to check that renewal runs. Find out which certificate option your install uses before you decide which of the two duties is yours.